A screenshot and a typed question can both serve as input, while the reply comes back as text only. Knowledge is most extensive and reliable through June 2026, which is what the term reliable knowledge cutoff means, and the training data cutoff falls in that same month. This combination of text and images in, text out, and matching June 2026 cutoffs describes Claude Opus 5.5, a legacy model on Claude Platform.